`enforcement_status` summarizes, in one value, the restrictions and bans that Anthropic has open on a Claude Platform user profile, the record for an end customer. Its listed values are `unrestricted`, `restricted`, and `banned`, and Anthropic can add others. When your code reads a value that it doesn't recognize, handle the profile as `restricted`. Don't map the unknown value to `unrestricted` or to `banned`.